Olga runs a one-person consultancy on Claude Max. Midweek, she exhausts her separate weekly limit for Fable while in Claude Code and still has client work to finish.

Max subscribers who reach a usage limit can pick among four routes. Enabling usage credits lets them keep going on the Max plan after reaching the five-hour session limit, the general weekly limit, or the separate Fable weekly limit, which covers Olga's case. Upgrading to Ultra is worth considering for someone who hits limits consistently. Switching to a Claude Console account and purchasing API usage credits suits an intensive coding sprint, with usage billed at standard API rates. Waiting for the limits to reset is the remaining option.

One resource won't help her: the monthly API credits included with Max can't be used in Claude Code or the Claude apps, not even for usage credits.